**Q: How much real-model testing stands behind the single agent loop kit, and can I see the results?**

Two runs of the support-desk example, by one person on one model. According to the README of the single agent loop kit (GitHub repository anthropics/single-agent-loop-kit), the first run covered the audit, a twelve-task baseline and the returns fold, a fold being the conversion of a subagent into a skill and tools in the main agent. The second covered a seventeen-task baseline and the `diagnostics` subagent called as a tool. Both are recorded as they came out in `examples/support-desk/example-run/`. Each write-up says what was removed from it after the run and what its run did not show.